During a busy afternoon, a data analyst at an insurance company sends Claude many requests that include JSON schemas. Some start coming back with a 429 status, and she suspects a mistake in one of her schemas.

The error code tells a different story. In the Claude Messages API, `schema_compilation_rate_limit_exceeded` (HTTP 429) means that the request's JSON schemas can't be compiled now. The usual reason is that the organization reached its schema compilation limit, so the limit concerns her whole organization rather than the single request.

The response carries a `retry-after` header. Her script should read that header, wait until the time it gives has passed, and then retry the request.